**Tracing where a Slack channel's Claude setting comes from**

Claude's behavior in a Slack channel can be shaped at three levels: the organization's Slack defaults in claude.ai, the workspace, and the channel, with each setting following its own inheritance rule. An admin puzzled by that behavior needs to know which settings apply and the origin of each, and may then want to adjust the channel or its workspace. Both the audit and the adjustment are handled by the Claude Tag API, in beta and open only to Claude Enterprise organizations.